A board-game distributor prototyped its Claude connection on one Linux machine with Docker Compose and is now moving it to Kubernetes. The developer assumes that the check on the downloaded software has to be relearned for the new environment, and has scheduled it for after go-live to save time.

Both assumptions are off for the Claude Enterprise MCP tunnel stack. The "verify the release" step is identical on Helm and on Docker Compose, so the procedure from the prototype carries over unchanged. Its place in the schedule is before you deploy, which means moving it ahead of go-live.

What differs between the two methods is how you identify an install's release. Helm installs report a chart version through `helm list -n mcp-tunnel`, while Docker Compose deployments are identified by the image digests in the deployment directory's `.env` file.